Zoho Books has no profit and loss report endpoint, according to the business-pulse skill in Anthropic's Small Business plugin, so month-to-date revenue there is invoiced revenue and must be described as such. It is the count and summed `total` returned for the month's `date_start`/`date_end` with `response_option=3`. Receivables are the summed `balance` under `status=unpaid` with `response_option=3`. Aging is bucketed manually by due date from `status=overdue` results sorted by `due_date`, which include `customer_name`, `balance`, `email` and `due_days` (for example "Overdue by 323 days"). All three queries use `list_invoices`.